**Q: Total newcomer. The Create in AWS step gave me a file. Do I just run it, or am I supposed to fill things in first?**

Read it before you run it. In the Amazon S3 setup for Enterprise Frontier Safeguards (in beta), the **Create in AWS** step gives you a CloudFormation template or a Terraform file, and it contains each role's full policy, with every action and condition.

You can set only one value yourself: `ReviewExpiryDays`, named `review_expiry_days` in Terraform. It controls when Safety Case files and your team's responses expire, defaults to 2,555 days, and goes up to 9,999. Files expire even when their review isn't complete, so ask your Anthropic account team before setting a low number.